**Q: On WSL2, `/ship` is complaining about empty `.bashrc` and `.gitconfig` files in my repo that I never made. I'll just delete them, right?**

Don't delete them yet. On Linux and WSL2, the Claude Code sandbox keeps empty files like these in your checkout while a sandboxed command runs, and it needs them until that command ends. Stashing, committing, or deleting them before then is the wrong move.

Stop the command, for example from `/tasks`, or wait for it to finish, and the sandbox removes the files. Remove leftovers yourself only if they're still there after every sandboxed command has ended. Then run `/ship` again with the same arguments.